Buffering governs the timing of `agent.message`, the event that holds response text in Claude Managed Agents (beta). The session waits for the model request behind a message to complete and emits the event only then, so its text shows up after generation rather than during it. Event delta previews are the feature for rendering the response while the model is still producing it.